A legal aid office or clinic works under supervision, so setup of Anthropic's litigation-legal plugin asks those users about the supervising attorney of record, the sign-off chain and how the review queue works. Government, in-house, midsize-firm and large-firm lawyers are instead taken through an internal-contacts table, an authority ladder and the complete escalation chain. Where a solo or small firm has no hierarchy, escalating means consulting a colleague or outside counsel for a second opinion and not seeking approval. These three treatments follow from the practice-setting answer in the cold-start-interview skill of anthropics/claude-for-legal.